`read_only` has three causes on a Claude Tag Bundle credential, and any one of them makes it `true`. The first is an `auth.type` that the Claude Tag API can't add. The second is a setting that the API doesn't have. The third is that Claude can't use the credential because it's waiting for approval or isn't enabled in claude.ai. The Claude Tag API is in beta for Claude Enterprise organizations only.